**Stopping colleagues from choosing looser rules**

A university lab administrator lets graduate students start agent sessions. One student might try to run a simple agent under the broader network access meant for another project.

In the openshell-policy design in anthropics/claude-quickstarts (Claude Managed Agents tools in NVIDIA OpenShell sandboxes), a session creator is held from picking a wider profile, the setup whose `policy.yaml` a session runs under. Profiles belong to environments, and the operator maps them. In addition, `profiles.<p>.agents` lists who may run there.

That list has a condition: with `agents` empty, any agent sent to that environment runs under its profile. An administrator who wants the broad profile kept to particular agents has to name them in `profiles.<p>.agents`. The dispatcher hook refuses an agent that the profile does not admit.